Beacon is an internal Block service for which Block engineers taught Claude to write code. They built an MCP server, MCP being the means by which Block's agent codename goose connects to diverse systems, that teaches the large language models on Databricks how to submit code to Beacon. As Anthropic's Block case study reports, machine learning engineers can then create sophisticated data features without deep knowledge of Block's backend systems.